**Long-running agent keeps overflowing its context**

*My Claude agent runs long sessions, and I load every relevant note into the prompt at the start. The context window fills up. Is there a better pattern?*

Try just-in-time context retrieval, which the Claude API's memory tool supports. The idea is to stop loading all relevant information up front. The agent writes what it learns into memory files and reads a file back only when it needs it. The active context then stays focused on the task at hand. That benefit matters most in your situation, since long-running sessions would otherwise overwhelm the context window. The memory tool is available on Claude 4 and later models, and your application executes the file reads and writes that Claude requests.